**`view` and `str_replace` as a debugging pair**

`view` and `str_replace` are the two text editor tool commands (`str_replace_based_edit_tool`, type `text_editor_20250728`) that `claude-opus-5-6` uses, in that order, to fix a syntax error in `primes.py` through the Claude Messages API. The `view` call brings in the file's contents, where the model locates a `for` line without its colon. The edit then follows:

```json
{
  "command": "str_replace",
  "path": "primes.py",
  "old_str": "for num in range(2, limit + 1)",
  "new_str": "for num in range(2, limit + 1):"
}
```